Delivery times for `external_key.failed` and `external_key.recovered` in Claude API organization webhooks (beta) depend on traffic. The usual figures assume that every workspace using the customer-managed encryption key gets about one Messages API request a minute. The failure event then comes within 30 minutes of the key being disabled or Anthropic's access being removed, and requests might still succeed at that point. The recovery event comes about 30 minutes after the key works again. Lighter traffic lengthens both waits.